# How to run the Spring AI Brave Search chatbot, a Java MCP client

The `brave-chatbot` example is a command-line chatbot written in Java. It pairs Spring AI's support for the Model Context Protocol (MCP) with the Brave Search MCP Server, and it uses Anthropic's Claude for natural language understanding. The client speaks MCP protocol version 2025-11-25.

**1. Check the prerequisites.** You need Java 17 or higher, Maven 3.6+ and npm, which brings `npx` with it. You also need two credentials: an Anthropic API key for Claude and a Brave Search API key.

**2. Get the code.** The example lives inside the Spring AI examples repository.

```bash
git clone https://github.com/spring-projects/spring-ai-examples.git
cd spring-ai-examples/model-context-protocol/web-search/brave-chatbot
```

**3. Export both keys.** Keep `ANTHROPIC_API_KEY` and `BRAVE_API_KEY` secure.

```bash
export ANTHROPIC_API_KEY='your-anthropic-api-key-here'
export BRAVE_API_KEY='your-brave-api-key-here'
```

**4. Build the application.**

```bash
./mvnw clean install
```

**5. Start it.** Either of these commands opens an interactive chat session:

```bash
./mvnw spring-boot:run
```

```bash
java -jar ./target/ai-mcp-brave-chatbot-0.0.1-SNAPSHOT.jar
```

**6. Ask questions.** The chatbot answers from built-in knowledge and runs a Brave Search query when it needs information from the internet. Earlier messages in the conversation stay available as context, and an answer can combine information from several sources.